Four numbers define a standard quality control pass before scvi-tools modelling: 200, 5,000, 20 and 3. The first two are the gene limits per cell in scanpy's `sc.pp.filter_cells(adata, min_genes=200)` and `sc.pp.filter_cells(adata, max_genes=5000)`. The third is the mitochondrial percentage cutoff, since a cell stays only when `pct_counts_mt` is below 20. The last belongs to `sc.pp.filter_genes(adata, min_cells=3)`. These thresholds come from the data preparation reference of the scvi-tools skill in Anthropic's Bio-Research plugin.